**Our Agent Skill has a script that emits one big blob, and splitting it into pages with an offset makes no sense. How do we keep it from getting cut off?**

Make the agent choose the destination. When an Agent Skill script's output is large and not amenable to pagination, the script can require an `--output` flag. The flag's value is either an output file or `-`, which explicitly opts in to stdout:

```bash
scripts/process.py --output report.csv data.csv
scripts/process.py --output - data.csv
```

The first call writes to `report.csv`, and the second prints to stdout by deliberate choice. This matters because many agent harnesses automatically truncate tool output beyond a threshold (for example, 10-30K characters), which can lose critical information.